Every new session on the self-hosted Claude Managed Agents Compose stack is started with an agent ID and an environment ID. You can look up both from their names with the `ant` CLI and keep them in shell variables. For an agent named "Quickstart agent":

```bash
AGENT_ID=$(ant beta:agents list --format raw \
  --transform 'data.#(name=="Quickstart agent").id' --raw-output)
```

For the environment, search for the name that the Docker Compose stack assigns, which is `compose-sandbox`:

```bash
ENVIRONMENT_ID=$(ant beta:environments list --format raw \
  --transform 'data.#(name=="compose-sandbox").id' --raw-output)
```